**Tests finished, I sent the result, and Claude called `wait` without mentioning it**

*Looking at the history, the assistant response just before my late result has nothing in `content`. Related?*

Quite possibly. With async tools on the Claude Messages API, a response that ends the turn while a call is marked `"running"` can have no blocks in `content`. The API accepts that empty response in `messages` with a late result after it, so you get no error. Claude might then call `wait`, the tool it uses to pause for results, and not report the result.

A loop that stores every response needs a check for this: leave an empty response out of `messages`. Take care when the result is ready, because two results for one call need a response from Claude between them.